In both of its modes, drill-me and explain-to-me, the case-brief skill of the claude-for-legal law-student plugin gives Claude the same duties. Claude asks what the student already got from reading, namely the facts, the issue and the holding. It supplies a blank template in the student's preferred format. It asks pointed follow-ups where a part is thin, such as "What were the key facts the court actually relied on?" It also flags confused or wrong understandings by comparing them with the court's actual language.